**Q: What do iOS developers keep asking about Zoom's Meeting SDK on the forums?**

The partner-built Zoom plugin for Claude, in Anthropic's knowledge-work-plugins repository, lists three under "Common Forum Questions" on its "Meeting SDK (iOS) Pointers" page (`references/ios.md` in the meeting-sdk skill). The first is about setup: "How do I initialize the iOS Meeting SDK?" The second concerns device access: "What permissions/entitlements do I need for camera/mic?" The third is about the meeting interface: "How do I customize UI vs default UI?" In other words, the recurring topics are initializing the SDK, getting the camera and microphone permissions and entitlements right, and customizing the interface rather than using the default one.